**Q: Everything worked for weeks, nobody touched the config, and now each call through our Claude Enterprise MCP tunnel produces `tls handshake failed` in the proxy log. Could the server certificate be behind it?**

It could. A `tls handshake failed` line on every request means Anthropic rejects the proxy's certificate, and two causes sit with the server certificate itself. First, it may have expired or failed to renew; follow the troubleshooting procedure for a server certificate that expired or didn't renew. Second, if you supply your own server certificate, it may miss one of the tunnel's requirements. Check the certificate, then renew it with one that passes. Also rule out the other two causes: a CA that isn't active on the tunnel, and an underscore in the route name. Research preview tunnels need release 3.0.0 or later for these steps.